One risk in rolling back self-hosted Claude Managed Agents comes from MCP servers: one of them could hand an agent token to an authorization server in the role of a grant. A grant, in the beta feature called workload authorization grants, is a JWT that your server signs and trades for an OAuth access token. To prevent this, go through each authorization server and keep its issuer URL and its token endpoint out of the old release's `agent_identity.direct.audiences`.